**Q: How does `daily-production-report` in Claude for Manufacturing locate the plant's settings?**

The skill tells Claude to find the plant setup first, using a shared script in the plugin. Claude is to run it from the task's own folder and never `cd` into the plugin:

```
python3 -I <this skill's folder>/../../shared/scripts/plant_setup.py find
```

After that, the instructions are to do the script's `setup_page_first` step, then read the plant profile at `profile_path` and any rate at `rates_path`, following the plugin's `shared/replies.md`. The profile holds plant settings that the report uses, such as the optional floor layout section and the `OEE thresholds` line.